**Q: To get my Claude artifact onto Explore, I just share it with my company and leave Show on Explore turned on, right? Anything I should know first?**

Yes, those are the two steps: share the artifact with your company and keep **Show on Explore** on. Explore is Claude's page, in beta as of December 9, 2026, where coworkers find shared artifacts like dashboards and calculators.

Before listing, consider what happens when a coworker chooses Make your own, which creates their private copy. According to Anthropic's changelog, that coworker's version may include your artifact's files, along with any saved data that the coworker can see.